**Q: In our Claude-powered app, users spend a while typing their question, then wait for the first word of the reply. Can that typing time be put to use?**

Yes, with speculative prompt caching. The idea is to warm the prompt cache speculatively while the user is still formulating the query, before it's been submitted. The benefit is a lower time-to-first-token, which is the wait before the first piece of Claude's response arrives. Anthropic's May 2025 recipe "Speculative prompt caching" in the Claude Cookbook demonstrates the technique. You can find it at platform.claude.com/cookbook under the Responses category.